Structured outputs with a raw JSON schema, which make Claude's response follow a plain JSON schema sent in the request, are supported on these models:

- Fable: `claude-fable-5-2`, `claude-fable-5-1`, `claude-fable-5`
- Mythos: `claude-mythos-5-2`, `claude-mythos-5-1`, `claude-mythos-5`, `claude-mythos-preview`
- Opus: `claude-opus-5-6`, `claude-opus-5-5`, `claude-opus-5`, `claude-opus-4-8`, `claude-opus-4-7`, `claude-opus-4-6`, `claude-opus-4-5-20251101`
- Sonnet: `claude-sonnet-5-6`, `claude-sonnet-5-5`, `claude-sonnet-5`, `claude-sonnet-4-6`
- Haiku: `claude-haiku-5-5`, `claude-haiku-4-5-20251001`